# A Conversation About Moving Article Summaries to Message Batches

*Two engineers at a news archive discuss a nightly job that calls Claude.*

**Priya:** We loop over 40,000 articles and call the Messages API once per article, waiting for each summary. Editors don't look at them until morning. It feels wasteful.

**Tom:** That job belongs on the Message Batches API. You submit the Messages requests together and they're processed asynchronously. Costs drop by 50 percent and throughput goes up compared with one-at-a-time calls.

**Priya:** Is summarization a normal use for it?

**Tom:** Bulk content generation is one of the typical ones, along with large-scale evaluations, moderating user-generated content, and analyzing big datasets. The test is high volume, cost sensitivity, and no need for an immediate response. Our reader-facing chat fails that test, so it stays synchronous.

**Priya:** How does my code change? Right now the answer comes back on the same call.

**Tom:** Your request creates a Message Batch that contains all the Messages requests. Each is handled independently of the others. You poll for the batch's status, and when processing has ended for all requests, you retrieve the results.

**Priya:** So the loop becomes submit, poll, collect. Can I reuse the request bodies as they are?

**Tom:** Mostly. I noticed that ours set `fallbacks`, the server-side fallback parameter. Remove it, because server-side fallback doesn't apply to batches and the parameter returns a validation error there.

**Priya:** And if a request is refused?

**Tom:** Then we handle it by retrying the refused batch requests, since `fallbacks` can't cover that case inside a batch.